`/v1/memory_stores` is the collection endpoint for memory stores, the workspace-scoped persistent memory of Claude Managed Agents (beta). The HTTP method selects one of two operations.

```
POST /v1/memory_stores   # CreateMemoryStore
GET  /v1/memory_stores   # ListMemoryStores
```

CreateMemoryStore builds a store from `name`, `description` and `metadata`. ListMemoryStores takes `include_archived`, `created_at_gte` and `created_at_lte`. Both use the beta header `agent-memory-2026-07-22`.